Producing a competitive analysis report can mean drawing on web search, internal databases, Slack message history and Notion pages, and then synthesizing the results. Anthropic uses this case to show two separate needs: access to external tools and data, and the procedural knowledge to use that access well. MCP servers meet the first need, such as reaching the internal databases. The second is met by a folder of instructions, scripts and resources that coordinates the sources, which Anthropic calls an Agent Skill. In Anthropic's view, skills and MCP servers work together naturally.